**Troubleshooting reference: refusal statuses from srt's proxy**

A process running under the Anthropic Sandbox Runtime (srt) may receive an error that came from srt's proxy instead of the server. `filterRequest` below is the allow-or-deny callback that library consumers set, and a terminated tunnel is an HTTPS connection that srt decrypts through `network.tlsTerminate`.

| Status | Cause |
| --- | --- |
| 400 with `X-Proxy-Error: ambiguous-request-target` | The target names a different path once normalised (dot segments, `%2e`, `\`, repeated leading slashes), and `network.ambiguousRequestTarget` has its default, `"refuse"`. |
| 400 in every `ambiguousRequestTarget` mode | The target is not origin form, an absolute `http(s)` URI, or `*` for `OPTIONS`, or it holds bytes that are not UTF-8. |
| 400, ending the tunnel | Inside a terminated tunnel, with or without `filterRequest`, the runtime's HTTP parser refused the request for a space, a malformed header or a raw non-ASCII byte in the target. `/café` has to be sent as `/caf%C3%A9`. |
| 403 | An allow decision carried `setHeaders` on a request received in cleartext while `network.allowPlaintextHeaderSet` was off, which is its default. Nothing is forwarded. |
| 405 | The method was `TRACE` or `TRACK` while `filterRequest` was set, because the response would echo a header the decision set. |
| 421 | With `network.requireHostMatch`, the Host header, TLS server name or absolute-form authority did not name the host and port the request was sent to. |

The ambiguous-target 400, the 405 and the 421 are all answered before `filterRequest` is asked. Each 400, 405 and 421 above is recorded as a violation. The ambiguous-target check exists because upstreams read such spellings differently, which lets a policy based on one reading be bypassed through another. The cleartext 403 also covers an absolute `https://` URI received in cleartext, and it never affects header removals.